`status: "completed"` on a `tool_result` block tells the Claude Messages API that the tool call has ended. It's one of three `status` values in async tools, the feature for sending slow results later, alongside `running` and `failed`. A block that has neither `status` nor `is_error` carries the same meaning, so an ordinary result with neither field is equivalent to a completed one.